A materials planner asks for the week's data to be pulled together while a colleague still has one of the spreadsheets open on another computer. On top of that, a field that the plant added to its business system is missing from the pull. He wonders whether the whole job will stop.

In the Claude for Manufacturing plugin, the data-consolidate skill joins the plant's exports and connector data into one dataset, and it tells Claude to continue past both problems. When a file is open and locked, Claude is to handle it gracefully, name the file and carry on with the rest. When a customer-added field in NetSuite, one of the ERP systems that the skill reads, is missing, the rule is never to hard-fail and to report the missing field instead.

The planner still gets a dataset, along with the name of the locked file and the missing field.